**Q: So Claude Academy is mostly passive reading with a fixed format, right?**

It isn't meant to be passive. Under Anthropic's principle that learning takes effort, Claude Academy's use cases, tutorials, and courses encourage learners to practice with Claude as they go, and its exercises encourage reflection and experimentation so people can discover what works best for them. Nor does Anthropic expect the format to stay fixed. In its August 20, 2026 post, the company said it believed the Claude Academy experience at that time was the most rigid it would ever be, and that with Claude it would be able to deliver very personalized learning activities and exercises at a scale not possible before.